A consultant is helping two clients let new customers register from inside Claude, and both are stuck. The first, a wedding-seating planner, lost its open connector review request after editing its OAuth app. The second, a fleet fuel-log tool, can't submit its connector at all, and its Claude Console organization has zero data retention.

Both clients want sign-up from your connector, the beta feature that offers **Continue with Claude** to people who add a connector, but they need different advice.

The seating planner's edit started a review of the app, which canceled the request and returned its connector to **Test link only** or **Not approved**. It requests the connector review again after the app's review ends.

The fuel-log tool is blocked by a data setting, as it would be with HIPAA readiness or a customer-managed encryption key. It can't submit in the Console, so it contacts Anthropic support.